Zoom Contact Center Voice (ZCC Voice) is supported by Zoom Realtime Media Streams (RTMS) with its own RTMS/ZCC Voice event family and product-specific stream/session identifiers. Its app type is a Contact Center or approved RTMS integration. The `zoom-rtms` skill in the partner-built Zoom plugin for Claude says to treat it as the same transport model with product-specific event payloads, since the core signaling/media socket model is shared across products once connected.